**Worked example: rotating an MCP tunnel token with curl on an existing integration**

A team has an older script built on the Claude Admin API's tunnel endpoints and wants a fresh token for one MCP tunnel. The Rotate Tunnel Token endpoint is deprecated, but existing integrations can keep using it with the `mcp-tunnels-2026-05-19` beta header and the `org:manage_tunnels` scope until the migration window ends and the endpoint is removed.

**Step 1: identify the tunnel.** Set `TUNNEL_ID` to the ID of the Tunnel. It fills `tunnel_id`, the single path parameter, which is a string.

**Step 2: send the request.**

```bash
curl https://api.anthropic.com/v1/organizations/tunnels/$TUNNEL_ID/rotate_token \
    -X POST \
    -H 'anthropic-version: 2026-10-21' \
    -H 'anthropic-beta: mcp-tunnels-2026-05-19' \
    -H "Authorization: Bearer $ANTHROPIC_API_KEY"
```

The command has no body because the one body parameter, `reason`, is optional. A team that wants the rotation explained can supply `reason` as free text, such as "scheduled quarterly rotation". It accepts a string or null, has a maximum length of 1024, and is recorded for audit.

**Step 3: read the result.** The endpoint answers with a `BetaOrganizationTunnelToken` object, as in this example 200 response:

```json
{
  "id": "ttkn_bb97000eaec162831399ca9b6684a4fdf5be49ace5683057b017aab5c87e19e0",
  "tunnel_token": "eyJhIjoiRVhBTVBMRSIsInQiOiJFWEFNUExFIiwicyI6IkVYQU1QTEUifQ==",
  "type": "tunnel_token"
}
```

Take the new token from `tunnel_token`, not from `id`, which is the field that starts with `ttkn_` here. The remaining field, `type`, reads `"tunnel_token"`.